A nonprofit rolling out Claude should limit the Owner role to one or two named people, according to Anthropic's guidance, and one of those people should also be the owner of the organization's AI use policy. Custom roles can be added as well when the organization is on Enterprise. To check who currently has which role on either a Team or an Enterprise plan, look under Organization settings > Members.